**I copied an example scheduled task prompt for Claude that mentions metric-definitions.md in a Marketing folder in Drive. Can I leave those names as they are?**

Leave them only if Claude can open a folder and file with those names through your connectors. A connector gives Claude access to a tool your team already uses, such as Google Drive, and Claude works through your account there with the same access you have. The Marketing folder and metric-definitions.md are example names. Change them to the folder and file where your own metric definitions are kept, and make sure these are reachable through a tool you have connected. The same applies to any other folder or file name in a scheduled task prompt.